**Changing `inferenceVertexOAuthClientId`**

`inferenceVertexOAuthClientId` names the OAuth client that Claude Desktop on 3P uses for in-app Google sign-in to Google Cloud's Agent Platform (formerly Vertex AI). If an administrator deploys a new client ID in this key, the app clears the Google refresh token that it had stored for the user. On the next launch, it shows the **Sign in with Google Cloud** page, so the user signs in once more.